**Which tools tool search covers (Claude Agent SDK)**

Tool search, the Claude Agent SDK's on-demand discovery of tool definitions, applies to all registered tools. The origin of a tool doesn't matter: those from remote MCP (Model Context Protocol) servers and those from custom SDK MCP servers are both covered. Core built-in tools are treated differently. The SDK loads tools such as Bash, Read, and Edit upfront.